A logistics firm keeps separate AWS accounts for dispatch and for reporting. Route briefings that Claude leaves unfinished in the dispatch account are meant to be completed by the reporting account's nightly batch run.

On Amazon Bedrock, both `bedrock-mantle` and `bedrock-runtime`, Resumable Messages (beta, header `resumption-2026-10-08`, not available in AWS GovCloud) rules that plan out twice. The resumption token that continues a stopped turn is scoped to the AWS account, which replaces the organization and workspace as the scope, so only the dispatch account can use it. And a request in a Bedrock batch inference job can't send a token, nor does it receive one.

The continuation must be an ordinary, non-batch request from the dispatch account. Message threads offer no alternative, since Bedrock doesn't have them, with or without Resumable Messages.